**Four mistaken beliefs about removing a channel from Claude Tag**

The Claude Tag API is a beta that only Claude Enterprise organizations can use. One of its operations removes a Slack channel from Claude Tag, and each belief below misreads what that operation does.

*"Removal archives the channel in Slack."* It doesn't. Only data held in Claude Tag is deleted. The Slack channel and every message in it stay as they were: not deleted, not archived, not changed. The two reasons to remove a channel are that it used Claude and is being retired, or that its sessions or memory are no longer needed.

*"Removal bans Claude from the channel."* A removed channel has no settings of its own, so it falls back on an inherited value for whether Claude is on, such as the value from its Slack workspace. Removal leaves that value alone. If it is off, Claude stays off. If it is on, Claude answers the next time it is mentioned. The way to keep Claude out is to change the channel's settings and turn Claude off.

*"Removal and reset are two names for one action."* A channel reset clears the channel's settings while its sessions and memory survive. Removal deletes settings, sessions, and memory together, and it can't be undone.

*"Nothing that Claude saved from the channel survives."* The channel's memory, meaning what Claude keeps about the channel between sessions, is deleted. Some related data can remain, including workspace notes that Claude saved from the channel, files on your self-hosted runners, and the memory and other data of a channel shared across an Enterprise Grid.